**Worked Example: From Valuation Methods to a Price Target**

This example follows the valuation pages of the initiating-coverage skill's report template, in Anthropic's anthropics/financial-services repository, using the template's own illustrative prices.

**Step 1: Peer multiples.** The comparables table ends with Max, 75th Percentile, Median, 25th Percentile and Min rows. An implied valuation then applies the peer multiples to the covered company's metrics.

**Step 2: Deals, if applicable.** When precedent transactions apply, each deal is listed with date, target, acquirer, deal value in $B, EV/Revenue, EV/EBITDA and premium (EV is enterprise value; EBITDA is earnings before interest, taxes, depreciation and amortization). A median row and a control premium analysis of typical industry premiums follow.

**Step 3: The football field.** This chart must be a horizontal bar chart showing every method's low-to-high range. The illustrative ranges are $42 to $58 for discounted cash flow (DCF) analysis, $45 to $55 for trading comps on a next-twelve-months (NTM) basis, and $48 to $60 for precedent transactions. Each bar gets its own color, a vertical line marks the $50 current price, and the overall range reads $42 to $60.

**Step 4: The target block.**

```
Current Price:              $XX.XX ([Date])
Price Target:               $YY.YY
Upside/Downside:            ZZ%

Recommendation:             BUY / HOLD / SELL
Time Horizon:               12 months

Catalysts:
• [Near-term catalyst with timeframe]
• [Medium-term catalyst with timeframe]
• [Long-term catalyst with timeframe]
```

The current price carries a date, and each of the three catalysts needs a timeframe. The repository's README states that its agents do not make investment recommendations and that every output is staged for human sign-off.